Two conditions decide whether an individual outside any Claude organization can log in to an app with a Claude account. The app must ask for no more than the account identifier, name, and email address, and the app must not be limited to the developer's organization. When both are true, organization membership isn't required of the user. This is how user eligibility works for such requests in signing in with Claude, the beta login feature on Claude Platform.